# "This workspace is connected to a different Claude organization" in Claude Tag

"This workspace is connected to a different Claude organization" is the title of a DM that Claude Tag, Claude's Slack integration, sends after a person selects **Connect Claude account** and signs in, only for the browser page to refuse the connection and name an organization mismatch. The message means the Claude account used to sign in belongs to one Claude organization while the Slack workspace is paired with another. Claude rejects the attempt, and nothing ends up connected.